**Rendering your own camera in the Zoom Video SDK for Web**

The partner-built Zoom plugin for Claude, kept in Anthropic's knowledge-work-plugins GitHub repository, includes a video-sdk skill with a video-rendering guide for the Zoom Video SDK for Web. The guide's first key point concerns which method puts video on the page: `renderVideo()` is deprecated, so apps should use `attachVideo()`. That call returns an element that the app appends to a container of its own.

A user's self view runs through the `stream` object, obtained from `client.getMediaStream()` after joining. The app starts capture with `stream.startVideo()`, then attaches the video for the current user's ID. Selfie mode is available through `await stream.mirrorVideo(true)`, which mirrors the user's own video, and `stream.isVideoMirrored()` reports whether mirroring is currently on.

Ending the self view takes two calls. `await stream.stopVideo()` stops capture and turns off the camera, yet the attached element is left showing black or a placeholder. Cleanup requires detaching the video, using the ID from `client.getCurrentUserInfo()`.

What `detachVideo()` returns varies: it can be one element or an array of elements. Code that removes the result from the DOM tests for both shapes.

```javascript
await stream.mirrorVideo(true);
const isMirrored = stream.isVideoMirrored();

// Later: turn off the camera, then clean up
await stream.stopVideo();
const currentUser = client.getCurrentUserInfo();
const elements = await stream.detachVideo(currentUser.userId);

if (Array.isArray(elements)) {
  elements.forEach(el => el.remove());
} else {
  elements.remove();
}
```